**Earliest point at which the tool name is known**

*I'd like to show "calling get_weather…" as soon as possible. Which streamed event tells me what Claude is calling, and are the arguments in it too?*

Look for `content_block_start`. In a streamed Claude Messages API response, that event opens a tool call, and its `content_block` has four fields: the type `tool_use`, the call's `id`, the tool's `name` and an `input` object.

```sse
event: content_block_start
data: {"type":"content_block_start","index":1,"content_block":{"type":"tool_use","id":"toolu_01T1x1fJ34qAmk2tNTrN7Up6","name":"get_weather","input":{}}}
```

The name and ID are usable immediately, which covers your status line. The arguments are not there yet: `input` starts as an empty `{}`, and the real values follow in `content_block_delta` events for the same index.